While tidying an old integration, Aiko, a backend developer at an insurer on Claude Enterprise, finds a beta header on every call that fetches plugin archives. She wants to delete it but worries the requests will stop working.

For the Download Plugin Version Archive endpoint of Anthropic's Plugins API, the header `anthropic-beta: ce-plugins-2026-09-01` is accepted but not required, so she can keep it or drop it. One condition applies: a request that omits the beta header must send `anthropic-version`. A call without the beta header looks like this:

```bash
curl https://api.anthropic.com/v1/organizations/plugins/$PLUGIN_ID/versions/$VERSION/content \
    -H 'anthropic-version: 2026-10-21' \
    -H "Authorization: Bearer $ANTHROPIC_API_KEY"
```

Before removing the beta line, Aiko should confirm that her HTTP client sets `anthropic-version`. The Plugins API is not available to Claude Console organizations or organizations with HIPAA readiness enabled.